`client.beta.agents.create` is the Python SDK call that creates an agent in Claude Managed Agents (beta). The example passes a `name`, a `model` and a `tools` list holding one custom tool, `deploy`, whose input schema requires a `branch` string. The returned object holds the new agent's ID in `agent.id`.

```python
from anthropic import Anthropic

client = Anthropic()

agent = client.beta.agents.create(
    name="Release Agent",
    model="claude-opus-5-6",
    tools=[
        {
            "type": "custom",
            "name": "deploy",
            "description": "Deploy a Git branch to staging",
            "input_schema": {
                "type": "object",
                "properties": {
                    "branch": {"type": "string", "description": "Branch name"},
                },
                "required": ["branch"],
            },
        },
    ],
)
print(agent.id)
```